**What's the right grouping for a "busiest callers" leaderboard? Grouping by key doesn't tell me who is behind the traffic.**

Use `actor`, the identity that a request is attributed to, and rank by `requests`. With the Usage and Cost Analytics API (beta) in Python:

```python
client = anthropic.Anthropic()

rows = client.beta.organization.analytics.usage.list(
    starting_at="2026-09-01T00:00:00Z",
    ending_at="2026-10-01T00:00:00Z",
    group_by=["actor"],
    order_by="requests",
    limit=25,
)

for row in rows:
    print(f"{row.group.actor}: {row.usage.requests}")
```

The output lists users, service accounts, and API keys, largest request count first. `limit=25` sets only the page size, because the SDK fetches further pages as you iterate; stop the loop yourself for a top 25. Usage that can't be attributed to any identity has `actor: null`.